**A report due, an odd channel, a sensitive connector**

Leadership wants a list of how Claude is configured in all Slack channels. A team can't explain Claude's behavior in one of theirs. An owner of a sensitive system asks where access to it has been attached. These three requests are the typical triggers for auditing Claude Tag settings. The audit runs on the Claude Tag API, which combines channel, workspace and Slack default levels and shows Bundle attachments (Bundles are named sets of access). That API is in beta, for Claude Enterprise organizations only.